Agent selection is a spend control for risk detection in self-hosted Claude Managed Agents. Risk detection reviews agent sessions, and each review is a billed call to Claude Haiku 5.5. An administrator can select fewer agents to review, which narrows what the checks cover. This control sits alongside the daily spend limit of $2,000 USD at list prices, at which checks stop.